Priya runs reporting for a regional furniture retailer. Store managers send her questions in plain English, such as which product lines sold best last quarter, and she turns each one into a database query by hand. She wants to learn how a language model could write those queries from the managers' own wording.

The Text-to-SQL with Claude guide addresses this. It lives in the `capabilities/text_to_sql` folder of Anthropic's claude-cookbooks repository on GitHub, and it teaches how to generate complex SQL queries from natural language. SQL is the language used to query databases. The guide covers three approaches: prompting techniques, self-improvement, and retrieval-augmented generation (RAG), which enhances Claude's capabilities with domain-specific knowledge. Priya begins by opening the main tutorial notebook, `guide.ipynb`, in that folder.